Marta maintains a build-artifact server and has a firm opinion on how two agents writing the same file should avoid overwriting each other's changes. Her plan is to persuade one of the people in charge and consider the matter settled.

That plan misreads how the Model Context Protocol (MCP) Filesystems Working Group makes decisions. The group aligns MCP Resources with filesystem semantics, and optimistic concurrency control, meaning how two writers avoid a lost update, is one of its in-scope topics. Technical design within scope is decided by WG consensus. The Leads act alone on scheduling, on proposal priority and on SEP triage and closure, but design is not on that list. Marta needs the agreement of the working group, and the working session, held for technical discussion and proposal review, is a place to make her case.